**Controlling how the server transforms an image**

Before the model observes an image sent through the Claude beta Messages API, the server can transform it. A developer chooses those transformations with a set of keys and values: the key identifies a condition under which the server transforms images, and the value picks the transformation to use. Conditions that the developer does not list continue with their default behavior, so sending `{}` produces the same result as not sending the field at all. The object that carries these settings is named `BetaImageTransformationsParam`.